Usage credit receipts cover purchases of usage credits on Claude Pro, Max, and Ultra plans bought on the web, for subscribers who have enabled usage credits. Every such purchase is charged apart from the subscription and gets a receipt of its own. That includes usage bundles the subscriber buys and purchases that auto-reload makes automatically. As a result, a subscriber can receive two receipts in a single month, one for the plan and one for the credits.